Making products accessible and useful to organizations working on the world's hardest problems is a responsibility Anthropic says it carries as a public benefit corporation. It stated this on October 26, 2026, while also saying it would keep building with nonprofit organizations across several releases. The first of those releases was the Claude for Nonprofits plugin, a set of skills and connectors announced that day.